**Need an enum for `error_code` on code execution. Full list, and which sub-tool sends what?**

Claude's code execution tool defines six values. It has two sub-tools, `bash_code_execution` for shell commands and `text_editor_code_execution` for viewing, creating and editing files, and four of the codes are common to both.

| Code | Comes from | Meaning |
| --- | --- | --- |
| `unavailable` | Both | The tool is temporarily unavailable |
| `execution_time_exceeded` | Both | The call ran past the maximum execution time |
| `invalid_tool_input` | Both | The tool got invalid parameters |
| `too_many_requests` | Both | The tool usage rate limit was exceeded |
| `output_file_too_large` | bash only | Command output went over the maximum size |
| `file_not_found` | text_editor only | The file to view or edit doesn't exist |